The outreach-composer skill in Anthropic's Small Business plugin ends its cold outreach sequence with a fourth message, the close-out. It is sent on day +21, runs no longer than 40 words, and tells the prospect that the sender will stop. According to the skill, a clean "I'll leave it here, reach out anytime" gets more replies than any of the middle messages in the sequence. The reason it gives is that this message removes the pressure.